`remaining connection slots are reserved` and `sorry, too many clients already` are PostgreSQL messages that can appear in Claude apps gateway logs. They show up in the `postgres connection closed` warnings of running replicas, or in the boot log of a new replica. Either message means the gateway's replicas are asking for more connections than the database has left for the gateway, so PostgreSQL refuses the extra ones. Size the connection pool so the total fits.